Carmen is finishing a tidy-up tool for her Claude Platform organization. It offers "check" and "remove" commands for a set of key records. She typed both results as `BetaExternalKey`, the type she already uses when reading one of those records, and now doubts that choice.

Her doubt is justified. In the Anthropic TypeScript SDK, the two beta methods she needs for organization external keys each have their own return type, and neither type name starts with `Beta`. `client.beta.organization.externalKeys.validate(externalKeyID)` sends POST /v1/organizations/external_keys/{external_key_id}/validate and returns an `ExternalKeyValidateResponse`. `client.beta.organization.externalKeys.delete(externalKeyID)` sends DELETE /v1/organizations/external_keys/{external_key_id} and returns an `ExternalKeyDeleteResponse`. Each takes the external key's ID as its sole argument, with no parameters object after it.

```ts
// client: the SDK client
const validation = await client.beta.organization.externalKeys.validate(externalKeyID);
const deletion = await client.beta.organization.externalKeys.delete(externalKeyID);
```